An investor relations manager is curious which other companies an automated preview would set beside hers, and how many. In the `earnings-preview-single` skill of the S&P Global plugin (anthropics/financial-services repository), the peer group is chosen at the start of Phase 3, Competitor Analysis.

The skill tells Claude to call `get_competitors_from_identifiers` with `competitor_source="all"`. From the results, Claude selects the top 5-7 most relevant public competitors. That group then drives the rest of the phase: prices, diluted EPS, market cap and consensus estimates are gathered for the subject company and for every selected competitor. The report's competitor comparison table must show both LTM (Last Twelve Months) and NTM (Next Twelve Months) P/E. The plugin's README notes that generated outputs are not guaranteed to be correct and should always be verified.